The Claude API offers adaptive thinking, where Claude decides per request whether to think and for how long, through both the Messages API and Managed Agents. The same models are supported in each: Claude Fable 5.2, Mythos 5.2, Fable 5.1, Mythos 5.1, Fable 5, Mythos 5, Mythos Preview, Opus 5.6, Opus 5.5, Opus 5, Opus 4.8, Opus 4.7, Opus 4.6, Sonnet 5.6, Sonnet 5.5, Sonnet 5, Sonnet 4.6, and Haiku 5.5.